**Q: Am I right that k12-lesson-differentiation isn't finished until the teacher signs off on everything, even after revisions?**

Correct. Anthropic's k12-lesson-differentiation skill reaches Step 6, completion, only when the teacher has confirmed satisfaction with all four documents: the teacher plan and the three tier documents for below, at and above grade level. To get that confirmation, the skill has Claude ask whether the teacher is satisfied with all four artifacts or wants changes. This satisfaction ask comes last in the delivering chat message and must not be skipped. It appears on every output turn, so a turn that delivers revised documents ends with the same question.